**My MCP client on protocol 2026-07-28 gets no log messages from the server. I assumed servers send them to everyone automatically. Is there a switch?**

Logging is opt-in. Under Model Context Protocol (MCP) version 2026-07-28, the client asks for server logs by setting the key `"io.modelcontextprotocol/logLevel"` in a request's `_meta` field. That is how it opts in to `notifications/message`, the notification (typed `LoggingMessageNotification`) that carries a log message from server to client. Check whether your requests include that key in `_meta`, spelled exactly with the `io.modelcontextprotocol/` prefix. One caution before you build much on it: the `notifications/message` logging notification is deprecated as of that same version, 2026-07-28.